**Giving Claude direct access to brand material**

Brand rules often sit in two places: design values in a library file and written guidance in the team's docs. When you build a brand skill (a reusable command like /on-brand) in Claude Cowork, Claude can read both where they live, with permissions and access remaining in your hands. Each tool needs its own connector. For published variables, type styles and components, that is the Figma connector; for the brand guidelines and voice doc, it is the Notion connector.